When a report section's synthesis is rewritten in the Clinical Trial Forecast skill, the facts and citations already established in the prior version are meant to survive. Only a contradiction from a new source releases the agent from keeping one of them, and in that case the agent must say explicitly that the contradiction exists. This carry-forward rule for `knowledge/{{section}}.md` is part of the skill's integrator prompt, the file `clinical-trial-forecast/prompts/integrator.md` in Anthropic's anthropics/life-sciences repository on GitHub.